**Q: Fallback credit token was redeemed but the credited amount is zero. Bug?**

That result alone doesn't indicate a bug. With fallback credit, the Claude Platform beta enabled by `fallback-credit-2026-07-01`, the amount can be zero even on a redeemed token. The token is what a refusal gives you so that a retry on another model bills previously cached tokens at the read price instead of the write price. One case that yields zero is when the fallback model's cache already holds the prompt. A zero amount means the credit moved no tokens from `cache_creation_input_tokens` to `cache_read_input_tokens` in the retry's `usage`.